**The `subject` on a flagged message has a teammate's name in a role session ARN. Is that proof it was them?** This is Claude Platform on AWS.

Not by itself. On Claude Platform on AWS, a message read from the Safety Cases API (beta, part of the Compliance API) gives the sender as a `federated_actor` that names the AWS caller. Its `subject` holds the caller's identifier, and when that is a role session's ARN, the caller might have chosen the session name.

The other field, `provider.signed_principal`, holds the IAM principal's ARN, and AWS signs that value. Look there to see which IAM principal made the call. To establish which person wrote the prompt, use your own logs.